The setup script and environment variables that a Slack channel's work depends on need attention when an admin moves that channel to a more permissive Claude Tag environment. The admin has to copy these items, along with anything else the work still requires, out of the current environment and into the replacement. The copying is necessary because each session runs on a single environment, which is Claude Tag's name for the sandboxed compute configuration behind a channel's sessions.